The overlap in the model × effort cost walk is the region where a smaller Claude model working hard competes with a smarter model barely trying. It opens after tier k fails the eval's quality floor and then passes at higher effort, which makes that cell the incumbent with cost c*. Cells of tier k-1 that are projected under c* may still be run; these runs are overlap probes. Nowhere else does the walk branch.